Before writing a parser for an IT chat bot that reports how Claude is configured, a developer at a food delivery company wants to see one real response in her terminal. The Compliance API's effective organization settings endpoint supplies it. With cURL, she puts a linked organization's UUID in the path and uses a Compliance Access Key that has `read:compliance_org_data`:

```bash
curl --fail-with-body -sS \
  "https://api.anthropic.com/v1/compliance/organizations/91012d09-e48b-438e-a489-1bebfd8fa6f9/settings" \
  -H "x-api-key: $ANTHROPIC_COMPLIANCE_ACCESS_KEY" \
  -H "anthropic-version: 2026-10-21"
```

The JSON that comes back has four top-level fields. `type` is `"effective_organization_settings"`, and `organization_id` identifies the organization she queried. `settings` is an array of rows describing the enforced settings, while `api_keys` is an array describing Compliance Access Keys. Her bot reads its answers from the `settings` array.